Having asked for fixes after a security scan, Dmitri, a backend contractor, sees no changes in his source files. He wonders where the fixes went and how he is supposed to use them.

The Claude Security plugin for Claude Code puts suggested patches in the report's `patches/` folder, inside the timestamped `CLAUDE-SECURITY-<timestamp>/` directory that holds the scan's results. The folder contains one `F<n>.patch` file per finding, a short note beside each patch explaining the change and how to apply it, and an index.

His source files are unchanged because the plugin applies nothing for him. To apply a patch himself, Dmitri runs the command from its note, with the report's timestamp and the finding's number filled in:

```
git apply CLAUDE-SECURITY-<ts>/patches/F<n>.patch
```